**Question:** With summary indexed documents, I assumed Claude only writes the summaries and something else scores the full texts. Correct?

**Answer:** No. In this advanced retrieval-augmented generation (RAG) approach, Claude handles both jobs: it summarizes every document in the corpus concisely, then ranks each summary's relevance to the query. Summaries, not full texts, get ranked. A Python sketch, given an existing `client`, a `corpus` list and a `query`:

```python
def ask(prompt):
    response = client.messages.create(
        model="claude-opus-5-6",
        max_tokens=16000,
        messages=[{"role": "user", "content": prompt}],
    )
    return next(block.text for block in response.content if block.type == "text")

summaries = [ask(f"Summarize concisely:\n{doc}") for doc in corpus]
listing = "\n".join(f"{i}: {s}" for i, s in enumerate(summaries))
ranking = ask(f"Rank these summaries by relevance to: {query}\n{listing}")
```